**Questions and Answers for Evaluating the Replit Plugin for Claude**

*What does the plugin produce?*
Replit's listing in the Claude marketplace says that its MCP server, the piece that links Claude to Replit, turns prompts into live, deployed apps. Databases, authentication, and custom domains are named as part of the result. Replit Agent is what powers the server.

*Does the user need to know how to program?*
No, according to the listing, which states "No coding experience required."

*What can a user do once a build has started?*
Three activities are described. A user can open a live preview URL as the app builds, can iterate on the app through conversation, and can ask Replit Agent questions about the project.

*Which authentication and transport methods does the server support?*
OAuth 2.0 is the supported authentication method, and Streamable HTTP is the supported transport. The server integrates with Replit's cloud development platform.

*How many tools does the plugin list, and what are they called?*
There are five: `create_app_from_prompt`, `resolve_app_by_name`, `update_app_using_prompt`, `ask_question`, and `import-claude-design-from-url`.

*Do the tool names line up with the described capabilities?*
Several do. Turning a prompt into a deployed app corresponds by name to `create_app_from_prompt`, conversational iteration to `update_app_using_prompt`, and questions for Replit Agent to `ask_question`. The remaining two tools, `resolve_app_by_name` and `import-claude-design-from-url`, appear in the same list.